Input for turns 2 and 3 of a Claude API conversation with thinking and tools differs on models that strip previous thinking blocks, which are Opus models before Claude Opus 4.5, Sonnet models before Claude Sonnet 4.6, and Haiku models through Claude Haiku 4.5. Turn 2's input is the tools, user message, thinking, text response, tool use and tool result. Turn 3's input is the tools, user message, text response, tool use, tool result, second text response and new user message. The thinking block is absent from turn 3.